A desktop app for bowling-league organizers, written in C#, should stop with a clear message when AWS credentials are missing, and otherwise send its prompts to Claude Opus 4.6 through the US.

Anthropic's C# SDK covers this on Amazon Bedrock's `bedrock-runtime` endpoint. `AnthropicBedrockCredentialsHelper.FromEnv()` is awaited for credentials, and `?? throw` raises an exception when none come back:

```csharp
using Anthropic.Bedrock;
using Anthropic.Models.Messages;

AnthropicBedrockClient client = new(
    await AnthropicBedrockCredentialsHelper.FromEnv()
    ?? throw new InvalidOperationException("AWS credentials not configured.")
);

var response = await client.Messages.Create(new MessageCreateParams
{
    Model = "us.anthropic.claude-opus-4-6-v1",
    MaxTokens = 256,
    Messages = [new() { Role = Role.User, Content = "Hello, world" }],
});
```

The `us.` prefix picks the US regional endpoint, so `AWS_REGION` needs a covered region such as `us-west-2`. Because requests to Claude Opus 4.6 on Bedrock that send API version `2026-10-21` can return a 400 error, pin an SDK version that predates it.